An office move is coming up, and facilities coordinator Andre has asked a developer to automate the Zoom side: see which Cisco and Polycom rooms exist, add the new ones, edit some and remove those left behind.

These are managed room endpoints in Zoom's Conference Room Connector (CRC). The Zoom plugin in Anthropic's knowledge-work-plugins repository lists their granular OAuth scopes, the per-endpoint permission strings, in the Cisco/Polycom Rooms group of its reference. "List Managed Rooms" uses `crc:read:list_rooms`, and "Get a Managed Room" uses `crc:read:room`. Adding a room uses `crc:write:room`, editing uses `crc:update:room`, and removing uses `crc:delete:room`.

Each scope finishes with `:admin` or `:master`, giving strings such as `crc:delete:room:master`. The developer should note that listing uses the resource `list_rooms`, whereas the other four operations use `room`.